Every `GET` request and every validation request to the Claude Plugins API draws on one shared budget of 300 requests per minute. That budget belongs to the organization in which the key was created; for a key lacking an organization of its own, the parent organization is counted instead. A script paging through versions with List Plugin Versions, `GET /v1/organizations/plugins/{plugin_id}/versions`, therefore uses the same limit as other Plugins API reads. The API is offered only to Claude Enterprise organizations, apart from those with HIPAA readiness enabled.